Kwame leads backend work at a freight-tracking company. After each change by Claude Code he improvises a review: sometimes tests, sometimes a skim of the edits, rarely both. He wants a fixed sequence and a clear verdict at the end.

A verification skill gives him that. In Claude Code, a skill is a folder whose `SKILL.md` file holds a triggering description and a procedure. For verification, the procedure has four steps:

1. Run the test suite.
2. Read the diff, meaning the lines that changed.
3. Check that no test was weakened just to make things pass.
4. Report pass or fail, with the evidence attached.

Kwame writes these four steps into `SKILL.md`. When a finished change matches the skill's description, the whole flow runs without his asking, and he receives a result with its supporting evidence.